**Q: Before I open a pull request against an MCP repo, do I have to sign over my copyright? I assumed foundation-style projects always require that.**

That assumption doesn't hold for the Model Context Protocol. No contributor or copyright holder is required to assign copyright to the project. Participants acknowledge that the copyright in every new contribution stays with its copyright holder, as an independent work of authorship.

Ownership and licensing are separate matters, though. You keep the copyright, but code and specification contributions to MCP must still be made under the Apache License, Version 2.0, unless the Core Maintainers have approved a different open license as an exception.